**My understanding is that the Claude Agent SDK for Python's end-to-end tests run in CI when something is pushed to `main`, with the API key stored as a GitHub secret. Do I have that right?**

Yes. The end-to-end tests in the `e2e-tests/` directory run automatically through GitHub Actions on pushes to the `main` branch, and the workflow takes `ANTHROPIC_API_KEY` from GitHub Secrets. The README lists one more trigger, manual workflow dispatch, which lets someone start the workflow by hand. The key is needed in CI for the same reason it is needed locally: the tests call the actual Claude API and fail when `ANTHROPIC_API_KEY` is not set.